`404` responses during enrollment link creation have two things to check once the user profile ID is known to be right. A Claude Platform vendor creating the link, which lets a customer apply to Anthropic for zero data retention (ZDR), should confirm that it accepted the Platform Zero Data Retention terms and that the organization is set to **Customer use** in the Verification Portal. Access can take a few minutes. An error that continues goes to the account team.